An event planner asked Claude in Slack to compare three caterers. The thread has since turned into forty messages about seating, and Claude keeps chiming in. She still likes its help elsewhere in the channel and doesn't want to change anything for her colleagues.

Claude Tag receives every reply in a thread it has joined, with no further mention needed, which explains the interruptions. The fix for a single busy thread is to tell Claude, inside that thread, to wait for a mention:

```text
@Claude only respond when I @-mention you
```

Claude stops following that thread, and the rest of the channel is unaffected. The planner doesn't have to touch the channel's **How Claude participates** setting, which would change Claude's replies for everyone in the channel. If a second thread gets noisy later, she sends the same line there.